**The general-purpose Ultralytics skill for Claude**

A task might touch YOLO weights in `.pt` files, the `ultralytics` package in Python, the `yolo` command-line tool or Ultralytics Platform itself. It might be about annotating a dataset, training, validating, predicting, tracking, exporting or deploying. The Ultralytics YOLO plugin on the Claude marketplace describes one skill as applying to any such task, and that skill is simply named `yolo`.